**Q: We're a Microsoft Entra ID shop, no Google accounts anywhere. I see two possible routes for getting Claude Desktop onto Google Cloud's Agent Platform. Which one is preferred?**

In-app Workforce Identity sign-in is the recommended route. It applies to Claude Desktop on 3P users who sign in with Microsoft Entra ID, Okta or another identity provider and don't have Google accounts, and it lets them use their corporate identity inside the app. The other route is to give those users Google identities backed by your identity provider and then use in-app Google sign-in. Both approaches reach Google Cloud's Agent Platform (formerly Vertex AI) with no per-device prerequisite, but only the second involves provisioning Google identities for your users.